**We're mostly a Ruby and Java team. Can we use the prebuilt worker to serve wrapped MCP tools?**

The prebuilt route isn't available in those languages. In Claude Managed Agents (beta), serving MCP tools wrapped as custom tools from a self-hosted sandbox uses `EnvironmentWorker`, and only the Python, TypeScript, and Go SDKs include it. The `ant` CLI worker doesn't fill the gap, since it has no way to register a custom tool implementation.

With one of the three supported SDKs, have the worker connect at startup to the same MCP server whose tools you declared on the agent. It then keeps a single MCP session open for as long as the worker lives.